The nightly script that a university IT analyst runs against Zoom has begun failing partway through. He has read the error response and now suspects either his credentials or the number of calls he is making, but he needs to know what to inspect for each.

Steps four and five of the troubleshooting checklist in the partner-built Zoom plugin (anthropics/knowledge-work-plugins) define both checks for Zoom REST API calls. Verifying authentication has two parts: confirming that the token is valid and confirming that the scopes are present. A token missing scopes is the cause the plugin gives for Zoom error 4700. Checking rate limits means monitoring the `X-RateLimit-Remaining` response header, which the plugin reads in JavaScript this way:

```javascript
const remaining = response.headers.get('X-RateLimit-Remaining');
```

Logging that value during the run shows him how much of the rate limit is left as the script proceeds.